# Design note: token limits and the byte limit in Claude Code

Claude Code conversations can run into three size boundaries. Two are counted in tokens and one in bytes, and they have different consequences.

**The context window** is the model's token capacity. When `/context` shows a `Context exceeds` warning and you have turned auto-compact off, the session is blocked. Messages fail with `Context limit reached`, or with `Prompt is too long` in `-p` output, until you run `/compact` (if the warning names it) or `/clear`.

**A compaction window** is also counted in tokens but can sit below the context window. The 200K boundary on 1M-context models is one example. Going past it doesn't necessarily break anything, since requests can still succeed, and `/context` words its warning accordingly:

```text
Context is 94k tokens past the 200k-token compaction window — run /compact to reduce usage.
```

**The 32MB request limit** belongs to the API and applies to the raw request body before any tokenization takes place. It is separate from the context window. Exceeding it produces `Request too large (max 32MB)`, typically after large pasted content, tool results, or attachments.

| Boundary | Measured in | What you see |
| :- | :- | :- |
| Context window | Tokens | `Context exceeds the 200k-token limit by 94k tokens` |
| Compaction window | Tokens | `Context is 94k tokens past the 200k-token compaction window` |
| Request limit | Bytes (32MB) | `Request too large (max 32MB)` |

For the byte limit, the preventive habit is to give Claude the path of a large file and leave its contents unpasted. Claude can then read the file in chunks.